The Meeting SDK Electron runbook in the partner-built Zoom plugin (part of Anthropic's knowledge-work-plugins repository) carries a warning about naming: "SDK/API names can drift by version." Because of that, it tells developers to validate current names before release, against either the official docs or the raw-docs kept in the repository. For Electron it lists the official docs at https://developers.zoom.us/docs/meeting-sdk/electron/ and raw docs such as `raw-docs/developers.zoom.us/docs/meeting-sdk/electron/`.